Two fields make up a `system.message` event, which Claude Managed Agents uses to append system-level context to a session. `type` is the string `"system.message"`, and `content` is an array of text items, each an object with `"type": "text"` and a `text` string. The array accepts between 1 and 1000 such items.

```json
{
  "type": "system.message",
  "content": [
    {"type": "text", "text": "Keep replies under three paragraphs."}
  ]
}
```

The event is accepted only when the agent's primary model supports it, which rules out Claude Sonnet 5, for example.